Shorter timings alone don't show that a Claude application still answers as well as before; that takes an eval, a test that scores the project's output. In a project lacking one, a latency change might have altered answer quality and there is no way to check. The `/claude-api latency-optimize` workflow flags this gap on the timing results themselves, labeling them "quality not checked".